# Questions from Claude Code administrators deploying the Claude Office add-ins

These answers cover Claude for Excel, PowerPoint, Word, and Outlook running on a third-party platform: an LLM gateway, Amazon Bedrock, Google Cloud Vertex AI, or Microsoft Foundry.

**We configure Claude Code's gateway authentication with environment variables. What is the equivalent?**
Environment variables, a settings file, and helper scripts are Claude Code's options. The add-ins use Google OAuth for Vertex AI, an Azure API key for key-based Foundry, and manual entry in the add-in UI for a gateway. Microsoft Entra ID covers Bedrock, keyless Foundry, and Entra gateways managed from the Enterprise Admin Console.

**Will the add-in's credential appear in the OS keychain?**
The keychain, along with environment variables, is where Claude Code stores credentials. The add-ins store theirs in the browser's localStorage within a sandboxed iframe.

**How do we expose a custom model name?**
With `gateway_api_format: anthropic` in the manifest, the add-in takes names from your gateway's model list, which it fetches with `GET /v1/models`. Claude Code configures such names through environment variables instead.

**How do users reach our internal tools?**
Through connectors, which on a third-party platform are remote MCP servers that you list in the `mcp_servers` configuration key or in the Enterprise Admin Console. The add-in calls each one straight from the user's machine, with no Anthropic service in the middle, so every server has to accept requests that come from a browser.